An email listener in Anthropic's Email Agent Demo has to say how it is identified, how it appears in the UI, whether it starts active and which event it responds to. The listener-creator skill's template records this in a unique and descriptive `id`, a human-readable `name`, `enabled: true` and an `event` value such as `"email_received"`, with an optional `description` alongside. These five fields make up the exported object, declared as `export const config: ListenerConfig`.